The `agents/` folder of a Claude Code plugin defines subagents, one per Markdown file. A subagent is a separate assistant that has its own instructions and its own context window. Claude can delegate a task to it and receive a result. The frontmatter gives the name and says when to use it, and the body serves as the system prompt:

```markdown
---
name: security-reviewer
description: Reviews code changes for security issues. Use after edits to authentication or input handling.
model: sonnet
---

You are a security reviewer. Read the changed files and report injection, authentication, and secrets-handling risks.
```